**`ALLOWED_HOSTS` and `ALLOWED_ORIGINS`: HTTP 421 and 403**

`ALLOWED_HOSTS` and `ALLOWED_ORIGINS` are two header allowlists in the HTTP transport of the Claude Managed Agents TypeScript MCP server (`managed-agents/mcp-server-typescript` in anthropics/claude-quickstarts). When the `Host` header isn't in `ALLOWED_HOSTS`, the server answers HTTP 421. The fix is to add the tunnel or deploy hostname, with the port if the client sends one. When a request carries an `Origin` header that isn't in `ALLOWED_ORIGINS`, the answer is HTTP 403, which indicates that a browser is calling, not an MCP client.